**Q: I came across something called Kauneonga in the Claude marketplace. Is that one of Anthropic's own plugins?**

No. Kauneonga is made by Kauneonga LLC. The mix-up is understandable, because its listing among the plugins in the Claude marketplace carries the label "Anthropic verified". That label appears alongside a separate line naming Kauneonga LLC as the maker.

As for what it is for, the Kauneonga plugin lets people work with their answering service from Claude. According to its marketplace listing, that covers checking messages, setting up follow-up To Dos, and updating who is on call and how they are reached. Users do all of this with their own client portal login.